**The Claude Console keeps saying it can't connect and asking me to try again, right after a Google permission prompt. I'm on Claude Models on Google Cloud (Anthropic managed). What am I missing?**

You may have skipped a checkbox. When you open the Claude Console for Claude Models on Google Cloud (Anthropic managed), Google might show a consent screen asking you to allow it. On that screen, select the Google account that you use in the Google Cloud console. If Google displays a checkbox labeled **See, create, edit, and delete your Anthropic-managed Claude Platform resources**, select it first and then click **Continue**. Leaving it unselected produces the behavior you describe: the Claude Console can't connect and asks you to try again.